**Text deltas and input JSON deltas in Claude API streaming**

A content block delta is an incremental update to one content block in a streamed Claude API response. The Claude Cookbook guide "Retrieval augmented generation" (July 2, 2024, written for older Claude 3 models) described two types. A text delta carried a text string. An input JSON delta carried a piece of the JSON object that forms a tool's input, placed in a field named `partial_json`.